Keeping a Claude Code plugin easy to maintain depends, according to Anthropic's guidance, on applying one structure across the whole plugin, holding directory depth to a manageable level, and following community standards. The three items are titled "Consistent patterns", "Minimize nesting" and "Use conventions". They appear under Maintainability in the best practices of `component-patterns.md`, a reference in the plugin-structure skill that ships with the plugin-dev plugin in anthropics/claude-plugins-official.